**Claude Code Setups in the claude-code-playground Repository**

The GitHub repository anthropics/claude-code-playground is a collection of Claude Code setups, skills and demos maintained by the Anthropic DevRel team. It is not an official Anthropic product, and its entries are provided as-is, with no support and no guarantee that they still work. One part of it, the `claude-code/` directory, carries the title "Claude Code setups" and shows how people on that team actually configure Claude Code.

The directory is organized so that each subdirectory holds one kind of setup. There are five:

- `hooks/`
- `claude-md/`
- `settings/`
- `workflows/`
- `mods/`

Three of them each cover a single configuration element. Hook examples are in `claude-code/hooks/`. Real `CLAUDE.md` files, each accompanied by commentary, are in `claude-code/claude-md/`. Examples of the `settings.json` file are in `claude-code/settings/`. A reader who wants to study one mechanism in isolation can go straight to the matching folder.

The README of the directory is explicit about the status of this material: "These are personal setups shared as-is, not recommendations." The repository's top-level README takes the same position for everything it contains, asking readers to treat it as "here is what we did", not "here is what you should do". It also warns that examples may break as Claude Code, the Claude API and the models change.